**`auto_stop` when sandboxes are launched separately**

`auto_stop=False` is the setting to give the Python SDK's work poller when the host passes each claimed work item to a sandbox that it launches separately, as in the sandbox-per-session pattern of self-hosted Claude Managed Agents (beta). The reason is ownership: the launched sandbox is responsible for the stop call.

```python
async for work in client.beta.environments.work.poller(
    environment_id=environment_id,
    environment_key=environment_key,
    auto_stop=False,
):
    await launch_container(work)
```

In this loop, `client` is an `AsyncAnthropic` client and `launch_container` is your own sandbox launcher.